# Case study: first session on a platform team's Helm install of Claude Managed Agents

Dana needs an agent to inspect a sandbox directory. Her platform team runs self-hosted Claude Managed Agents on Kubernetes, installed with the Helm charts.

Since the server isn't hers, she starts by asking the team for its address and authentication method, knowing that operators may use single sign-on. She installs the latest `ant` CLI and points her terminal at the server.

A session needs an agent ID and an environment ID. Dana creates an agent on the server, which gives her the first. For the second she runs:

```bash
ant beta:environments list
```

A colleague who used the quickstart stack told her to look for `compose-sandbox`, but that name belongs to the quickstart stack. The Helm charts create an environment called `default`, so she copies the ID listed with it. Had she been running her own workers, the ID to use would have been the one printed by the admin CLI.

She exports both values as `AGENT_ID` and `ENVIRONMENT_ID` and writes the Python SDK call:

```python
import os
from anthropic import Anthropic

client = Anthropic()
session = client.beta.sessions.create(
    agent=os.environ["AGENT_ID"],
    environment_id=os.environ["ENVIRONMENT_ID"],
    initial_events=[
        {
            "type": "user.message",
            "content": [
                {"type": "text", "text": "List the files in the working directory."}
            ],
        },
    ],
)
print(session.id)
```

The `initial_events` list means that no second request is needed for the opening message. The output is an ID with the `sesn_` prefix, and the agent starts on the task immediately. Its built-in tools, such as `bash`, run on a worker that serves the chosen environment.